**What does `replayed` mean on a streamed delta?**

Saw `"replayed": true` on a `content_block_delta` event from the beta Claude Messages API. What is it telling me?

**Answer:** It marks output that isn't new. The `replayed` field is `true` when the response that returned the token already showed this output. It is a boolean that sits on the `content_block_delta` event itself, next to `type`, `index` and `delta`, rather than inside the `delta` object:

```json
{"type": "content_block_delta", "index": 0, "delta": {"type": "text_delta", "text": "Hello"}, "replayed": true}
```

The field is optional, so your parser should also handle `content_block_delta` events that don't include it.